**Claude Tag and its API: an introduction**

Claude Tag is the name for Claude acting as a teammate inside Slack. A person mentions Claude in a channel, and Claude replies in the thread. Configuring that behavior by hand works for a few channels, but it becomes tedious when, say, every new project gets its own channel and each one needs different instructions. The Claude Tag API hands that work to your own systems. They can change the settings of Slack channels and workspaces, audit those settings, and control what Claude can access in each place.

The API is in beta, and only Claude Enterprise organizations can use it.

Settings live at three levels. At the top are the organization's Slack defaults, which are kept in claude.ai. Each Slack workspace inherits from those defaults, and each Slack channel inherits from the workspace that it belongs to.

Inheritance does not follow one universal rule, because every setting has a rule of its own. Two cases show the difference. For whether Claude is on, a channel can depart from its workspace: the workspace keeps Claude off, and the channel turns Claude on. For instructions, the channel's text adds to the workspace's text. If a workspace says "Keep answers brief." and one of its channels says "Answer in the language of the question.", the channel's sentence is added to the workspace's sentence and does not displace it. A project channel therefore needs to store only the instructions that are particular to that project.